Wage/hour Q&A is a jurisdiction-aware skill in the Claude for Legal `employment-legal` plugin that answers wage and hour or general employment questions. A user runs it with a question:

```
/employment-legal:wage-hour-qa [question]
```

According to the plugin's README, the skill cites the rule but flags close calls for human review. The README follows this with a warning: "Classification decisions have consequences."